Each week, a restaurant review site scores a fixed set of sample reviews with Claude to track quality. The results table records only the short model nickname from the config file, and the analyst cannot tell from it exactly which model produced a given row. The developer also wants the job to stop early if someone mistypes the name.

The Models API handles both needs, and it became usable in the Claude API without a beta header on December 17, 2024. It was described as doing three things: querying available models, validating model IDs, and resolving model aliases to their canonical model IDs. An alias is an alternate name that stands for a canonical ID. At the start of each run, the job can validate the configured name, resolve it, and store the canonical ID beside the scores.